**Q: What is the Whimsical plugin I saw in the Claude marketplace?**

Whimsical is a plugin listed in the Claude marketplace on claude.com. Its one-line description reads "Create and edit flowcharts, mind maps, wireframes, and other diagrams and docs." Both verbs matter: the Whimsical plugin can produce a new diagram or document from a conversation with Claude, and it can also change ones that already exist in a Whimsical workspace. The listing page has an "Add to Claude" button, and the plugin works by connecting to a Whimsical account.